# On-call handoff: MCP-connected assistant, first week on Claude Sonnet 5.6

This assistant reaches its tools through the MCP connector, which attaches MCP servers to Claude API requests by name. It moved from Claude Sonnet 5.5 to Claude Sonnet 5.6, and two kinds of 400 error can trace back to those servers. Tell them apart before changing anything.

**Kind one: a rejected server name.** Claude Sonnet 5.6 turns down some names that Claude Sonnet 5.5 allows. Our development config named a server `localhost:8080`, and the colon caused the failure. It is now `dev_tools`. A short name containing only ASCII letters, digits, hyphens, and underscores can stay as it is. Test any name outside that pattern, and rename the server if the API rejects it.

**Kind two: "bound to a different conversation."** When a Messages API request returns a thinking block to the model, the API verifies that the system prompt, the tools, and the messages ahead of that block are the same as before. Claude Sonnet 5.6 answers a failed check with this 400 error by default. A change in an MCP server's tool list can be enough to fail it, so ask whether a server team shipped a release mid-conversation. Also check our own code for edits to earlier turns. The identical request might have passed on Claude Sonnet 5.5, which makes old success logs poor evidence that the code is clean.

**While you are on shift:**

- Apply any migration fix that changes a request's tools to new conversations only. Ongoing conversations already contain thinking blocks, and the API compares the tools that came before them.
- Record which of the two errors each alert shows, since the remedies differ.
- Test the name of any newly added server unless it is short and uses only the safe characters.